**I looked through the `MessageCreateParams` builder calls in our code for a place to put a timeout. Where does a per-call timeout go in Anthropic's Java SDK?**

It goes in a second argument. The Anthropic Java SDK takes a per-request timeout through `com.anthropic.core.RequestOptions`, which you build and pass next to your `params` (the `MessageCreateParams` instance):

```java
import com.anthropic.core.RequestOptions;
import com.anthropic.models.messages.Message;
import java.time.Duration;

Message message = client
    .messages()
    .create(params, RequestOptions.builder()
        .timeout(Duration.ofSeconds(30))
        .build());
```

That call gets a 30-second limit. Other calls keep the client's default, which for non-streaming requests is 10 minutes unless you changed it with the client builder's `timeout` method.